**Top-level `cache_control` gets rejected on one of our Claude deployments but works on another. Bug?**

Probably not. A `cache_control` field at the top level of a request turns on automatic prompt caching, where the system chooses and advances the cache breakpoint for you. That feature isn't offered on every model or platform, and wherever it's missing the top-level field is rejected. In that case, use only explicit markers on content blocks:

```json
"system": [
  {"type": "text", "text": "<large shared prompt>", "cache_control": {"type": "ephemeral"}}
]
```

For a conversation, also mark the last content block of the most recently appended turn, which is the placement that automatic caching would otherwise give you. Check availability for each model and platform you target.